**We're reorganizing and need to combine two departments in Workable. My understanding is that the Workable MCP server can list departments but not edit them. True?**

No, the department tools go beyond listing. On the Claude marketplace, the Workable plugin's tool list shows five for departments: `get_departments`, `create_department`, `update_department`, `delete_department` and `merge_department`. Only the first is a retrieval tool, and the other four are named for creating, updating, deleting and merging. For combining departments, `merge_department` is the one whose name matches the job. All five are part of the Workable MCP server, which connects an AI assistant directly to Workable.